A two-person team is starting a recipe-planning app from scratch. They have no cloud contract to honor, and they want each new Claude model and feature without wondering whether an intermediary has picked it up yet.

The first-party Claude API, the RESTful API at `https://api.anthropic.com`, suits them. It offers direct access to the latest models and features, and Anthropic handles both billing and support. It is the best choice in three cases: a new integration, a need for full feature access, and a wish to deal with Anthropic directly. The recipe team matches all three.

To begin, they need a Claude Console account and a way to authenticate. On their own laptops they can run `ant auth login` to sign in with the CLI, and their app then sends messages to Claude with `POST /v1/messages`.